**Q: I'm new to this. Suppose I tell Claude Code I want to add wallets to Tres but haven't attached anything or typed any addresses yet. What happens?**

You get asked for the input. The TRES Finance plugin for Claude Code includes a skill named tres-wallets-upload, which onboards on-chain wallets and exchange accounts into Tres Finance. When there is no file and no wallets have been typed, the skill tells Claude to prompt you to either upload a file or use the manual table. Those are the two input methods its on-chain flow offers at the start: "Upload a file (CSV or Excel)" and "Enter manually in a table".